A retail group gives each of its brands a separate AWS account for a Claude-based shopping assistant. While linking them in Anthropic's Verification Portal so that approved programs can apply, an engineer sees "Account limit reached" after only six accounts.

Linked cloud accounts on Claude Platform have a default limit of 10 accounts on each cloud. Organizations that are linked together in the portal share that limit. In this case a sister organization, linked to the retail group in the portal, had already linked four AWS accounts, which brought the shared total to 10.

Because the count applies to each cloud, AWS accounts, Google Cloud projects, and Azure subscriptions each have their own default of 10. When planning which accounts to link, the engineer should include those linked by organizations that share the limit.